Fourteen rows in a table, a prompt to "confirm or correct each line," and one reply of "looks fine": that exchange confirms nothing, and the unread rows are where wrong joins come from. To avoid it, skills in the Claude for Manufacturing plugin are instructed to ask about each item individually and to record nothing beyond what the user confirmed. The guidance is found under "Confirming many things" in the plugin's shared file `approval-gates.md`.